100KB is the size cap for each text document held in a Claude Managed Agents (beta) memory store. The limit applies per document, so text longer than that doesn't fit in a single one. Every such document has two handles: a `path` giving its location in the store, and an ID beginning with `mem_`. The Claude API calls these documents memories.